# How to retrieve one Connector with curl

These steps fetch a single Connector, meaning a remote MCP server that your organization has added, through the Claude API's beta Connectors API. They apply to Claude Enterprise organizations without HIPAA readiness enabled; Claude Platform (Claude Console) organizations cannot use this API.

**1. Pick a credential.** Get Connector takes either of two kinds of key:

- an Admin API key that has the `read:connectors` scope or the `read:org_audit` scope, or
- a Compliance Access Key that has the `read:compliance_org_data` scope, which counts only while the Compliance API is enabled.

Store the key in `ANTHROPIC_API_KEY`.

**2. Set the Connector's ID.** The ID is a string that starts with `mcpsrv_`. Put it in `CONNECTOR_ID`, where it fills the `connector_id` segment of the path `/v1/organizations/connectors/{connector_id}`.

**3. Send the GET request.**

```bash
curl https://api.anthropic.com/v1/organizations/connectors/$CONNECTOR_ID \
    -H 'anthropic-version: 2026-10-21' \
    -H 'anthropic-beta: ce-connectors-2026-09-16' \
    -H "Authorization: Bearer $ANTHROPIC_API_KEY"
```

Three headers go with the call: the API version `2026-10-21`, the beta flag `ce-connectors-2026-09-16`, and the key as a bearer token.

**4. Keep the beta header on every call.** Dropping `anthropic-beta: ce-connectors-2026-09-16` makes the API answer `404`, the same response it would give if the endpoint did not exist. When the request is copied into a script or another HTTP client, check that this header came along.

A 200 response holds the record of the one Connector whose ID you passed.